**Q: Export options for Claude Design?**

Claude Design exports to three file formats: PDF, PowerPoint, or HTML. It can also send work to other apps through connectors, which link Claude Design to tools a user already works in. Anthropic's list of connectors includes Adobe, Base44, Canva, Gamma, Lovable, Miro, Replit, Vercel, and Wix. A user who needs a file can pick one of the three formats, while a user who wants to keep working in another app can send the design through a connector. Anthropic gave this list in its article "Claude Design now stays on brand for daily work."